An electric utility moves its outage-map service to a new address. A developer edits the secret that Claude uses so that it points at the new host, the edit is refused with status `409`, and she wonders whether part of it went through.

None of the host or path change did. She is using the Claude Tag API (beta, available to Claude Enterprise organizations only), and the code is `credential_already_exists`: another credential in the Bundle already has the `allowed_hosts` and `path_prefixes` that she asked for. After an update is refused this way, the credential that she tried to change keeps its old hosts and paths, so it still matches the previous address.

The conflicting credential's ID is in `error.details.credential_id`. She should read it before changing it, since it might hold another person's secret, which can't be restored.